`shared/artifact-style.md` is a file in the Claude for Manufacturing plugin, which sits in Anthropic's GitHub repository anthropics/claude-plugins-official. It defines the plugin's "house look", a single visual system shared by all of the plugin's skills. The file gives the skills two instructions up front: read it before building any HTML artifact, meaning a page the user opens and reads, and do not invent a new palette per skill.